**Q: MCP Registry login failed on a signature mismatch, and the error lists some fingerprints. What are those for?**

They identify the published keys that the Registry tried. When a signature does not match during `mcp-publisher login dns` or `mcp-publisher login http`, the official MCP Registry (in preview) puts those fingerprints in its error so you can compare them with the key you intended to publish. That comparison helps you spot a stale record, or a mismatch between the private key used for login and the published public key. The `Expected proof record:` line printed by the login command is a useful second check, because the published record's `k=` (algorithm) and `p=` (public key) values need to match it.